A head of R&D strategy has limited reading time before a pipeline meeting and asks how long each part of a trial forecast report can run. The copy-editing prompt of Anthropic's Clinical Trial Forecast skill gives Claude a relative target and absolute caps. The edited part should be 60–90% of the length of the input and never longer.

The hard ceilings depend on the part:

| Part | Maximum |
|---|---|
| Summary | 900 words |
| Narrative body ("How the forecast is built") | 3,500 words, including tables |
| Appendix | 2,500 words |
| Chapter | 3,000 words |

If he reads only the Summary, the rule limits it to 900 words. An input that exceeds its ceiling is to be cut down to that ceiling, in keeping with the prompt's goal that a specialist can read a part in ten minutes.